A student building a study-group app gets the video session to connect, but the buttons and panels appear as a jumble with no styling. His teammate also notices that nothing is torn down when a user leaves the page.

Both problems are among the common gotchas in the Zoom plugin's pre-built video UI guide. An app using the Zoom Video SDK UI Toolkit must import `videosdk-zoom-ui-toolkit.css`, or the UI will be unstyled. It must also always call `destroy()` on unmount to prevent memory leaks. The guide's React example imports the stylesheet like this:

```typescript
await import('@zoom/videosdk-ui-toolkit/dist/videosdk-zoom-ui-toolkit.css');
```

In the cleanup function returned from `useEffect`, it closes the session and destroys the toolkit:

```typescript
uitoolkitRef.current.closeSession(containerRef.current);
uitoolkitRef.current.destroy();
```

Here `uitoolkitRef` holds the toolkit and `containerRef` the element that it renders into.